**I was reading through the claude-quickstarts `openshell-policy` example and noticed the policy advisor guide files it bundles for the sandbox. My understanding is that they're NVIDIA's and Apache-licensed. Have I got that right, and where's the license text?**

Yes, that is correct. The two files of NVIDIA OpenShell's policy advisor guide, kept in `sandbox/openshell-skills` inside `managed-agents/self-hosted-sandboxes/openshell-policy`, carry the notice "Copyright (c) 2025-2026 NVIDIA CORPORATION & AFFILIATES" and are under the Apache License 2.0. You will find the license text in a file named `LICENSE` that sits beside them in the same directory. The directory's README also points to a `NOTICE` file, which is at the project root rather than next to the guide.